**Verifying the change on one Claude Desktop device**

After turning off server-side Auto mode checks for an LLM gateway deployment, have users quit Claude Desktop and open it again, since the new value doesn't apply until they do. Proof comes from the diagnostic report: choose **Help > Troubleshooting > Generate Diagnostic Report**, then **Export to file**, which saves a `.zip` file. The entry to look for is `inferenceGatewayAutoModeServerChecks = false`, and the file inside the archive that lists it is `managed-config.txt`.